**"Couldn't connect to {server}. Try again later."**

Claude Desktop 5.1231.0 or later can show: "Couldn't connect to {server}. Try again later. If it keeps failing, ask your IT admin whether a firewall or proxy is blocking MCP traffic." A related message is "Connection to server failed. You can try again." If either appears with no sign-in window and `main.log` contains an HTML block page from your network, a firewall or secure web gateway stopped the request to the managed MCP server before sign-in started. Send the block page to the network team, ask them to allow MCP traffic to the server's host, then have the user sign in again.